Seconds after a successful `terraform apply`, a coworking-space startup's engineer runs a plan out of habit and sees Terraform offering to modify the Claude agent that answers members' questions. She has edited nothing. A colleague shrugs and suggests applying again until it goes away.

With the Anthropic Terraform provider, which is in beta and manages Claude Platform resources as code, that result is not expected. A second plan after an apply is the standard check:

```bash
terraform apply
terraform plan
```

The plan should report `No changes`. A plan that proposes changes nobody made should be reported as a bug, in the issues of the provider's GitHub repository, `anthropics/terraform-provider-anthropic`, at https://github.com/anthropics/terraform-provider-anthropic/issues. Her next step is to confirm that the proposed changes really aren't hers, and then to open an issue there.